An API key and a JSON body both need announcing in headers when the example curl call renames an RBAC Group through the Claude API's beta Update RBAC Group endpoint, available only to Claude Enterprise organizations. The body, `{"name": "Engineering"}`, is labeled with `Content-Type: application/json`. The key is read from an environment variable and passed as a bearer credential in the header `Authorization: Bearer $ANTHROPIC_API_KEY`.